**Why Enter doesn't send the gray suggestion**

Pressing **Enter** while gray text sits in the empty prompt box of Claude Desktop's Code tab won't send that text, because it is only a proposal from Claude Code until you take it. Hit **Right arrow** or **Tab** first to turn it into real prompt text, change any wording you like, and only then use **Enter**. When you have a different request in mind, type it directly with no extra step. This two-stage behavior is how suggested prompts are accepted.